**Repository grants in Claude Tag bundles**

A repository grant in a Claude Tag bundle makes a GitHub repository available to Claude in every channel where that bundle applies. A bundle holds repositories, and the places it applies to decide which channels can use them. The grant controls availability only and copies no code into a session. Each session begins with nothing checked out. Claude clones a granted repository when the request names it, or when someone in the thread says which repository to add. For that reason, teams should put the repository's name in the first message of a code task.